Anthropic's Verification Portal (`portal.anthropic.com`) is the place organizations apply to Anthropic programs, and it's where a user profile enrollment link leads. It maintains a login session of its own, apart from the Claude Console and claude.ai. The end customer signs in with an Anthropic account, and anyone who has no Claude Console or claude.ai account creates one during that step. A person who belongs to several organizations then picks which one to link.